To keep older clients working after adopting Streamable HTTP, a Model Context Protocol (MCP) server should leave two legacy endpoints in place next to its new MCP endpoint: one for the Server-Sent Events (SSE) stream and one for POST. An operator can fold the legacy POST endpoint into the MCP endpoint, but doing so risks complexity that is not needed. This guidance in revision 2026-07-28 serves clients of the deprecated HTTP+SSE transport from protocol version 2024-11-05.